**Q: Our inference runs on Microsoft Foundry, so why would Code sessions in Claude Desktop need `api.anthropic.com` to fetch a web page?**

The reason is Claude Code's Web Fetch domain check, which uses `api.anthropic.com`. In Claude Desktop on third-party (3P), the perimeter firewall must allow that host when two conditions both hold: Code sessions can use Web Fetch, and `skipWebFetchPreflight` is not `true`.

When `skipWebFetchPreflight` is `true`, or Code sessions can't use Web Fetch, this particular requirement doesn't apply. The host can still be needed for other purposes, such as the update feed while `disableAutoUpdates` is `false` and `updateViaUpdatesHost` isn't set to `true`.